Courier assignments in a food delivery dispatcher occasionally take too long. The team reads OpenTelemetry traces to find slow steps, and a developer has started wrapping each Claude call in a hand-made timing record so that it shows up alongside the rest.

The Anthropic Rust SDK (in beta) can produce those records itself. With the `opentelemetry-0_33` Cargo feature turned on, the SDK emits a span (one timed entry in a trace) for each request.

```bash
cargo add anthropic --features opentelemetry-0_33
```

The spans go to the OpenTelemetry tracer provider that the application registers, so the dispatcher must register one. The setup is shown in the `telemetry` part of the crate's reference at https://docs.rs/anthropic. This is separate from the SDK's logging, which goes through the `tracing` crate.